**Q: I already built my server from the Express scaffold in `remote-http-scaffold.md`. I assume the Cloudflare Workers guide in the `build-mcp-server` skill just tells me how to host that same code?**

No. The Cloudflare Workers reference in Anthropic's mcp-server-dev plugin describes a separate, Workers-native scaffold, and it says outright that this scaffold is not a deploy target for the Express one. The two run on different runtimes. Its advice for choosing depends on what you need. Stick with Express if your MCP server has to be portable across hosts. Start with the Workers scaffold if the goal is simply to get the server live. Tool registration looks familiar either way, since both scaffolds use `registerTool()` on the same `McpServer`.